To get an organization's usage analytics as `Page<BetaAnalyticsUsageItem>`, a Rust program using the Anthropic Rust SDK needs the `GET /v1/organizations/analytics/usage` endpoint. The beta method for it is `list(UsageListParams)` on `client.beta().organization().analytics().usage()`. The similarly named `usage_report()` resource is separate: it calls `GET /v1/organizations/analytics/usage_report` and returns `Page<BetaAnalyticsUsageReportTimeBucket>`.

```rust
// usage_params: UsageListParams
client
    .beta()
    .organization()
    .analytics()
    .usage()
    .list(usage_params)
    .await
```